The head of learning at a mid-sized firm has to design AI training for a room that holds both complete beginners and people who build with these tools daily. A single course would bore one group and lose the other.

Steve Klementowski, Cyera's VP of AI, described the same gap in his company's Claude rollout. In a Q&A on claude.com he said the first section of a full-day session run by his colleague Joe Tustin drew a lot of reps who had never been in an agentic AI tool. Cyera also has AI engineers who, he said, "know ten times more than I can ever hope to know."

He did not present the problem as solved. He called it super hard to let AI-fluent employees run while bringing others along, and expected it to be one of the biggest challenges Cyera would continue to face in the next few months.